**Model override at session creation: update it too**

A model override is a model that your code sets when it creates a Claude Managed Agents (beta) session, used for that session in place of the agent's own model. During a migration it's a second place that needs editing. Besides updating `model` on the agent, set the new model in the override, along with the settings you chose for it, such as an effort level, fast mode through `speed`, or an inference geo pin. An override that names a retired model returns a 400 error.